Gustavo Sesay and a coworker both edit a shared artifact, a page that Claude publishes with its Artifact tool. Gustavo works in a local Claude Code session and has two concerns: he doesn't want his session interrupted whenever his coworker publishes, and he doesn't want to overwrite her newer version with his older one.

Claude Code 2.1.274 changed both behaviors. In local sessions, a new version published elsewhere no longer starts a turn. Claude learns of the new version from a later Artifact tool result.

On publishing, a publish built on an older version is now stopped before it is sent, and the newer page is supplied to merge. If Gustavo's coworker publishes first, his outdated publish doesn't go out; the newer page comes back so the two versions can be merged.